**From parsing magic words to real function calls**

A gym's booking assistant is prompted to print lines such as "CHECK_CLASS yoga" whenever it needs data, and a regular expression picks them out. The scheme breaks when the wording drifts, and a member who asks about three classes waits through three exchanges.

Custom tools on Claude Platform replace the convention. The developer defines each tool with a name, a description and an input schema, for instance one tool for class availability and one for membership status. Claude does not run these tools itself. It asks to call them, the gym's code runs them, and the code returns the result. Parallel tool use helps with the three-class question, because Claude can call several tools in one response. The app should be ready to find more than one call in a response and return a result for each.